A terminal assistant written in Python might print a status line for each summary while echoing reply text live. On the Claude Messages API, summaries come from threshold compaction (beta), enabled by the `compact_20260112` edit. Start events label the block as `"compaction"` or `"text"`, and delta events are labeled `"compaction_delta"` or `"text_delta"`. The SDK call that delivers them is `client.beta.messages.stream`, opened as a context manager.

```python
import anthropic

client = anthropic.Anthropic()
messages = [{"role": "user", "content": "Help me build a website"}]

with client.beta.messages.stream(
    betas=["compact-2026-01-12"],
    model="claude-sonnet-5-6",
    max_tokens=16000,
    messages=messages,
    context_management={"edits": [{"type": "compact_20260112"}]},
) as stream:
    for event in stream:
        match event.type:
            case "content_block_start":
                if event.content_block.type == "compaction":
                    print("[summarizing history]")
            case "content_block_delta":
                if event.delta.type == "compaction_delta":
                    print("[summary ready]")
                elif event.delta.type == "text_delta":
                    print(event.delta.text, end="", flush=True)
```